Scale is the third phase of Anthropic's Claude Cowork rollout framework, covering Months 4-6. Its actions are setting up an admin-provisioned plugin marketplace, encoding what the pilot taught as org-wide skills, and onboarding the next wave of users. Anthropic's guide "Deploying Claude across your organization" says to expect skills shared across teams, new hires ramping on encoded workflows, and declining support tickets of the "how do I" kind.